Corrections that a business owner makes while doing a task with Claude capture judgment they would never have thought to spell out. For that reason, a conversation in which the owner has just pulled the files, made the decisions and corrected Claude can serve as the specification for a new skill, with no second interview needed. Anthropic's Small Business plugin takes this view in its `build-agent` skill, which calls such a walkthrough the best starting point and tells Claude to extract the skill from the transcript.